**Decision guide: which Claude models carry old thinking forward?**

When thinking is enabled on the Claude API, a turn's output can contain a thinking block next to the text response. What happens to that block when you pass it back in later turns depends on the model.

**Models that keep previous thinking blocks by default**

- Claude Opus 4.5 and later Opus models
- Claude Sonnet 4.6 and later Sonnet models
- Claude Haiku 5.5
- Claude Fable 5.2, Claude Fable 5.1 and Claude Fable 5
- Claude Mythos 5.2, Claude Mythos 5.1, Claude Mythos 5 and Claude Mythos Preview

If you run one of these, plan for retained blocks to occupy the context window as ordinary input tokens. Plan for the cost too. Thinking tokens are charged once as output at the time of generation, and each retained block is then billed as input in later requests, the same as other conversation history.

**Models that strip previous thinking blocks**

- Opus models earlier than Claude Opus 4.5
- Sonnet models earlier than Claude Sonnet 4.6
- Every Haiku model through Claude Haiku 4.5

If you run one of these, no cleanup code is needed. Pass the blocks back and the API removes them from the history automatically, which saves token capacity for conversation content.

**If the default doesn't suit you**

Thinking block clearing overrides the model's default, and it works both ways. Use it to drop old blocks on a model such as Claude Opus 4.5, or to retain them on a model such as Claude Haiku 4.5.